**What cleanup do I owe if I want the other model to redo a refused turn from zero? We use server tools and a container.**

With Resumable Messages on the Claude API (beta, header `resumption-2026-10-08`), the other model starts again when the retry's `messages` has none of the turn's complete blocks, or when no block completed. Three tasks fall to you. Discard the turn's earlier blocks. Remove the incomplete block from your display, since the other model never sees it. Send `container` the same way the first request of the turn did. Plan for repeated work too: server tools can run again on a restart, even if they already ran before the refusal. The retry still needs `resumption.token` and must go out within 5 minutes.